`claude --resume <session-id>` resumes an interactive Claude Code session that was started inside another session, such as in a terminal window that Claude opened. Take the ID from the name of the session's transcript file, the local `.jsonl` file where the conversation is saved.

```
claude --resume <session-id>
```

A session like this doesn't appear in the session picker in terminals you opened yourself, and `claude --continue` skips it there too. If the session wasn't saved, you can't resume it.